# Code review: `server.json` for an npm-packaged MCP server

A teammate wants to publish a TypeScript weather server to the MCP Registry (in preview). Their `package.json` contains `"mcpName": "io.github.my-username/weather"`, the property the Registry uses to verify that an npm package matches its metadata. They generated `server.json` with `mcp-publisher init` and changed a few values:

```json
{
  "$schema": "https://static.modelcontextprotocol.io/schemas/2025-12-11/server.schema.json",
  "name": "io.github.my-username/weather-server",
  "description": "An MCP server that gives AI assistants current conditions, forecasts and alerts, built in TypeScript with care by our small team.",
  "repository": {
    "url": "https://github.com/my-username/mcp-weather-server",
    "source": "github"
  },
  "version": "1.0.1",
  "packages": [
    {
      "registryType": "npm",
      "identifier": "@my-username/mcp-weather-server",
      "version": "1.0.1",
      "transport": { "type": "stdio" },
      "environmentVariables": [
        {
          "description": "Your API key for the service",
          "isRequired": true,
          "format": "string",
          "isSecret": true,
          "name": "YOUR_API_KEY"
        }
      ]
    }
  ]
}
```

**The structure is fine.** The file has `$schema`, `name`, `description`, `repository` with `url` and `"source": "github"`, `version`, and a `packages` array. Its entry gives the `npm` registry type, the package identifier, a version, and the `stdio` transport.

**Blocking: `name`.** The value ends in `weather-server`, while `mcpName` ends in `weather`. The `name` in `server.json` must match `mcpName` in `package.json`, so change it to `io.github.my-username/weather`.

**Blocking: `description`.** The Registry caps this field at 100 characters, and anything longer fails validation. This text is over the limit. Cut it to what the server does, for example "An MCP server for weather information."

**Please edit: `environmentVariables`.** The `YOUR_API_KEY` item, with its `name`, `description`, `isRequired`, `format` and `isSecret` fields, is unedited template output from `init`. The MCP Registry tutorial deletes the whole array for its weather server example, which leaves `transport` as the last property of the package entry.